**Questions and answers: database URLs when upgrading self-hosted Claude Managed Agents**

**We set `store.listen_database_url` to a second database. Can it stay that way?**
Not if you upgrade from 0.17.0 or earlier. Both `store.listen_database_url` and `store.control_database_url`, when set, have to reach the database that `store.database_url` reaches. Otherwise the migration or the server fails.

**Can the migration share our transaction-mode pooler?**
In an upgrade from 0.17.0 or earlier, it can't, and the migration or the server fails if it does. Supply a direct connection through `store.migrate_database_url` on Docker Compose, or through `migrate.database.url` in the server values file on Kubernetes.

**Our string has no host in it. Is that a problem?**
The server starts only if a host is named in one of three places: the string, the string's PostgreSQL service file, or the `PGHOST` variable. This rule applies whichever release you come from, as do the three below.

**How should ports be written for several hosts?**
Either give one port in total, or give each host its own port. Three hosts with two ports fits neither form.

**Does the username have restrictions?**
It can't contain a colon (`:`).

**What if the URL states a value twice?**
Consider this string:

```text
postgres://app@db-a:5432/agents?port=6432
```

The query after the `?` gives port 6432, and the rest of the URL gives 5432. The server won't start with a mismatch like this in the user, password, host, port or database. Resolve it by keeping what the query says and removing the other value, which here means deleting `:5432`.